Sequential execution with a stop at the first failure is a valid way to run a batch of tool calls that Claude returns in one Claude API response. It suits tools with ordering dependencies, and the developer decides whether to use it, except with the computer use and browser use tools, which require it. One condition applies: every skipped call still gets a `tool_result` marked `is_error: true`.

```json
{
  "type": "tool_result",
  "tool_use_id": "toolu_02",
  "is_error": true,
  "content": "Not executed: the preceding write_file call failed."
}
```